**Incident review: a cost bump after enabling the 1-hour cache everywhere**

**What happened.** A coding agent on Claude Opus 5.5 used prompt caching, which bills a repeated request prefix at a reduced read price, with the 5-minute default duration. An engineer moved all traffic to the 1-hour duration, including conversations already in progress. Spend jumped that afternoon and then stayed above the old level.

**Cause of the jump.** Open conversations had been cached at 5 minutes. Anthropic's own test showed what follows: the first turn added at 1 hour wrote the entire prompt again, a single time. For a 100,000-token prompt on Opus 5.5 that turn cost $0.80 USD, where a turn that read the cache cost $0.02 USD of input.

**Cause of the lasting increase.** The agent runs unattended, with requests seconds apart, so its 5-minute entries were not expiring. The longer duration bought nothing and raised the write price from 1.25x to 2x the input price, the multipliers that all current Claude models share. With no pauses, Anthropic measured the default at about 15% to 18% cheaper on Opus 5.5 and about 19% cheaper on Claude Sonnet 5.5. Sessions resumed the next morning fared worse too. A gap beyond an hour outlasts both durations, any miss bills the whole prefix at the write price, and the 1-hour write price is the higher one.

**Actions.**
1. Return new conversations to the 5-minute default.
2. Fix the duration at the first request of each conversation and leave it alone.
3. Revisit the choice only if paused turns become common. Token counts put the break-even near 1 paused turn in 30 on Opus 5.5 and Sonnet 5.5, and the working threshold of 1 in 20 adds a margin. On Sonnet 5.5, costs were about level at 1 in 20, and the 5-minute setting cost 54% more at 1 in 10.